Strict validation is house style at a playlist-curation startup, so its parser throws an exception whenever a Claude response holds a value outside a fixed list. That habit is wrong for `input_transformations`, the Messages API field (beta header `thinking-binding-controls-2026-08-01`) that reports dropped or failed `thinking` blocks. Later checks add values, so entries with an unrecognized `type` or `reason` should be ignored. In Python, with `body` as the parsed JSON response:

```python
TYPES = {"thinking_dropped", "thinking_mismatch_allowed"}
REASONS = {"prefix_binding_mismatch", "model_binding_mismatch",
           "organization_binding_mismatch"}

known = [e for e in body.get("input_transformations", [])
         if e.get("type") in TYPES and e.get("reason") in REASONS]
```

The preserved-thinking test probe, `drop_block_probe.py`, knows the same three reasons and flags any other reason as `WARN`, which brings a new value to a developer's attention during testing.